Turning off Anthropic Human Review for a workspace has a lasting side effect, and so does attaching a customer-managed key or enabling the beta Enterprise Frontier Safeguards. On Claude Models on Google Cloud (Anthropic managed) or Claude Platform, any one of these begins recording, for that workspace alone, access by Anthropic personnel to covered data. This recording is Access Transparency, which stays on for good. An organization carrying your customers' EFS traffic follows other rules.